One green light on an internal dashboard stands for "all safety data delivered" at a company that builds a utility-bill explainer. The developer wired it to turn on whenever a new object shows up in the bucket after test calls.

The label claims more than the evidence supports. When you check Enterprise Frontier Safeguards (EFS, in beta) on Claude Models on Google Cloud (Anthropic managed), the objects that arrive after test requests are Sealed Safety Data. They don't show that Transcripts arrive, nor Safety Cases, which Anthropic sends for your team to review.

The developer should relabel the light as Sealed Safety Data only. A separate step belongs to the setup check: on the Claude Console's Workspaces page, select the workspace and see that **Cases, transcripts** under **Data retention** shows your bucket. If not, contact your Anthropic account team before sending real traffic.